**What the agents in a workflow run share, and what they keep apart**

Claude Managed Agents (beta) lets an agent write a *workflow*, a program that runs many agents and combines what they return. One execution of that program is a *workflow run*. The server gives every agent in the run a session thread of its own and opens these threads only as the workflow calls for them.

The file system is common ground. All of a run's threads operate inside the session's sandbox, so they work with the same files, including those of any memory store that the session mounts. Conversation history is private: each thread has a separate one.

Configuration is partly inherited. A workflow can define an agent itself, called an *inline agent*. The workflow writes that agent's system prompt, name and description, and the session agent's system prompt is not used. If the workflow leaves the name out, the server picks one. On the thread, `agent` has `type` `inline` and carries neither `id` nor `version`.

The remaining settings come from the *session agent*, the agent that the session runs. If the session agent uses `claude-sonnet-5-5`, its inline agents use that model too. Their tools, MCP servers and skills are a subset of the session agent's. They get the full set, but the API doesn't guarantee it. Each tool keeps its permission policy, and MCP servers are reached with the credentials that the session resolves for them.

Work itself is not strictly partitioned. A run can open two or more threads for one piece of work, so a tool may be called again for a job that it already handled. Every tool that the agents call has to be safe to call twice.